**Ubuntu/Debian packages for the Zoom Video SDK GTK app**

The "SDK Wrappers and GUI Integration" guide belongs to the partner-built Zoom plugin in Anthropic's knowledge-work-plugins repository. For a Linux desktop app that combines GTK with the Zoom Video SDK, it lists six Ubuntu/Debian build dependencies: `build-essential`, `cmake`, `libgtkmm-3.0-dev`, `libsdl2-dev`, `libasound2-dev` and `libcurl4-openssl-dev`. All six are installed with `sudo apt install`, in three commands of two packages each.

```bash
# Ubuntu/Debian
sudo apt install build-essential cmake
sudo apt install libgtkmm-3.0-dev libsdl2-dev
sudo apt install libasound2-dev libcurl4-openssl-dev
```